Administrators of Claude Desktop on third-party (3P) can keep deprecation warnings out of users' view for most of their run. That includes the notice about older servers, which warns of a security change for HTTPS and SSH servers that support only older encryption methods. The warnings are suppressed up to their final 24 hours, not beyond that point. The way to do it is to open the configuration source that the organization's devices use and give `disableConfigDeprecationWarnings` the value `true`.